A matter folder in the ai-governance-legal plugin of Anthropic's claude-for-legal repository, located at `matters/<slug>/`, holds three files and one optional subfolder. `matter.md` records the client, counterparty, matter type, key facts and overrides. `history.md` is a dated log of events, decisions, drafts and reviews. `notes.md` contains free-form working notes. The `outputs/` subfolder, when present, holds skill outputs for that matter.